A podcast directory wants to tag hundreds of thousands of episode transcripts by topic. Priced on Claude Opus 4.8 at $5 input and $25 output per million tokens, the job exceeds the developer's budget, and some transcripts are very long.

Claude Haiku 5.5 has the lowest starting price in the current lineup: from $0.10 per million input tokens and $0.50 per million output tokens. The word "from" marks these as starting rates, so the full price list is the place to confirm the final estimate.

The size limits equal those of Claude Opus 4.8: a 1M-token context window and 128K max output on the synchronous Messages API. Claude Haiku 5.5 supports adaptive thinking, where the model decides how much to think, steered by the effort parameter. Its default effort on the Claude API is `medium`, and its reliable knowledge cutoff is June 2026.